An invoicing service written in Python lets Claude generate Excel workbooks with the Claude API's code execution tool, then saves each download under the filename it came with. The project's root folder is the destination. A reviewer asks what happens if a name contains `../`.

That is a path traversal attack: directory segments in a filename steer the write to a location that the app never intended. Always sanitize filenames before writing files downloaded from the code execution tool to disk, and write them to a dedicated output directory. In Python, `os.path.basename()` keeps only the final part of the name:

```python
import os

safe_name = os.path.basename(filename)
target = os.path.join("invoice_output", safe_name)
```

Here `filename` is the name of the downloaded file, and `invoice_output` is a folder reserved for these files. The TypeScript counterpart is `path.basename()`.